**Q: Which tools can I count on in self-hosted Claude Managed Agents no matter who serves the model?**

Three kinds are available with every inference provider: custom tools, MCP tools, and the tools that your workers run. That covers `anthropic` (the Claude API), `bedrock`, `vertex`, `foundry`, and `gateway` (your own model gateway).

Other tool features vary. The web tools `web_search` and `web_fetch` work only with certain providers and gateway formats, and async tools aren't available everywhere either. Because custom tools and MCP servers work on all providers, they are also the way to give agents web access where the web tools are missing.